**A block should come with a reason and a way to rephrase**

When content moderation stops someone's input or flags a response, that person needs help understanding what caused the flag and how the message can be reworded appropriately. Feedback of this kind should be both informative and constructive, and providing it is a best practice for running Claude content moderation in production. The text can come from Claude itself: Anthropic's moderation examples for the Claude API ask for a JSON reply and deliver this feedback through its `explanation` field.